**Q: Most of our Claude jobs pass automated checks at a cheap setting, but a minority fail. Do I need to raise effort for the whole batch?**

No. Your automated checks are a usable failure signal, as tests, checkers and validators all are. Run every task at a low effort setting, then re-run only the failed ones at a higher setting. Effort is the Claude API control (`output_config.effort`, on models that expose it) for thinking and tool-call depth.

Choose this pattern for the cost saving, not for a lift in quality. When you calculate the saving, include what the checker costs to run, and account for the doubled wall-clock time on tasks that fail and run twice. Without a usable failure signal, the pattern does not apply.